How many tools does a plugin give Claude for looking into a database? A data analyst at a retail chain asks this because he wants to see which databases and collections exist, check their structure and size, and query them. The Natoma plugin's listing in the Claude marketplace answers him with eight database and collection tools:

```
list-collections
list-databases
collection-indexes
Collection-schema
find
insert-many
collection-storage-size
aggregate
```

The names line up with his goals: list-databases and list-collections for seeing what exists, Collection-schema, collection-indexes and collection-storage-size for structure and size, and find and aggregate for queries. The list also includes insert-many, whose name points to adding records. Note that Collection-schema is written with a capital C in the listing. Natoma is added through its "Add to Claude" link.